"Authorization with the MCP server failed" is the message a user can see while trying to connect Claude's Microsoft 365 connector when a Microsoft Entra Conditional Access policy blocks the connection. It comes with a reference code that starts with `ofid_`, and Anthropic's Support team can look that code up. This reading applies to the Microsoft 365 connector. When a different connector produces an `ofid_` code, the code alone doesn't mean that Conditional Access is the cause.